**How do I follow a dynamic workflow's progress in Claude Managed Agents? Is there a separate feed?**

The events come through the session's stream. In Claude Managed Agents (beta), a session whose agent has dynamic workflows turned on receives seven `workflow_run.*` event types there:

- `workflow_run.created`
- `workflow_run.status_running`
- `workflow_run.status_idle`
- `workflow_run.status_ended`
- `workflow_run.error`
- `workflow_run.phase_started`
- `workflow_run.phase_ended`

All seven include `workflow_run_id`, which identifies the workflow run, so you can group events by run. The field's spelling depends on the SDK language: Java uses `workflowRunId`, PHP uses `workflowRunID`, and C# and Go use `WorkflowRunID`.